Abhinay Kathuria, Director of AI/ML at Zendesk, argues to Zendesk customers that token price alone is the wrong way to judge a model. "You can't just look at token price in isolation," he said in Anthropic's Zendesk case study. "You have to look at the cost per task." Zendesk had chosen Claude Sonnet 4.6 for its custom agents after the model needed fewer steps to reach a decision in Zendesk's testing.